A contractor inherits a hotel booking chatbot with one handover note: "uses Claude on Google." Before changing anything, the contractor has to learn which of Google Cloud's two Claude offerings the bot calls.

Two checks in the code and logs answer this. The first is the SDK client name. A name containing `GoogleCloud` (`googlecloud` in Go) means Claude Models on Google Cloud (Anthropic managed), the Claude API operated by Anthropic. A name containing `Vertex` (`vertex` in Go) means Vertex AI, which Google operates.

The second is the host in request URLs. The Anthropic-managed platform uses `claude.googleapis.com`. Vertex AI uses a host containing `aiplatform`, such as `aiplatform.googleapis.com`.

If the chatbot's logs show calls to `aiplatform.googleapis.com`, it runs on Vertex AI, with that platform's own request format and feature set. Calls to `claude.googleapis.com` place it on the Anthropic-managed one.